Tomas runs corporate development and has a meeting with outside counsel tomorrow. No attorney has yet reviewed whether his deal is ready to close, and he is unsure what to bring.

When a non-lawyer asks for a closing certification without attorney review, the closing-checklist skill in Anthropic's claude-for-legal corporate-legal plugin provides a brief for the attorney. It covers:

- The full conditions-precedent list with status: done, in progress, not started.
- Anything where evidence of completion is weak or missing.
- Waivers or side letters needed for items that won't close in time.
- Open questions, such as pending counterparty consents and any MAC (material adverse change) or bring-down risk.

The brief also lists what to ask: is this ready to call closed, are any conditions being walked past that shouldn't be, and what needs to go on a schedule of exceptions. The final certification still waits for an explicit yes.